**An analytics page that appears before the feature is on**

Admins of a Claude Team organization may find a dashboard page for the new unified Claude experience even though the experience is turned off. Its presence does not mean the combined chat and Cowork experience is active. Any organization that can turn the experience on gets the page, whether it is on or off, and it is listed under Apps in the analytics dashboard as Chat and Cowork unified.